**Q: Since Claude is smart, can the scripts I bundle in an Agent Skill just fail and let Claude sort it out? I've also got a few hard-coded numbers I never explained.**

Both habits need changing. Bundled scripts should solve problems themselves and not defer them to Claude. Four expectations apply to a Skill's scripts:

* They solve the problem instead of handing it off.
* Their error handling is explicit and helpful. A good message is specific, such as "Field 'signature_date' not found. Available fields: customer_name, order_total, signature_date_signed".
* They have clear documentation.
* They contain no "voodoo constants," meaning values with no stated justification.

For your hard-coded numbers, justify each one so that the reason for the value is clear.